The `id` field of `ChatDeleteResponse`, the object that Anthropic's Compliance API returns for deleting a Claude chat, is deprecated. It is a string that always has the same value as `claude_chat_id`, the ID of the deleted chat. The deprecation notice reads: "Use `claude_chat_id` instead; `id` always has the same value."

```
claude_chat_id: string
id: string  (deprecated)
```